**`CLAUDE_CODE_GATEWAY_HINT_HEADERS` in Claude Code**

`CLAUDE_CODE_GATEWAY_HINT_HEADERS` was the opt-in switch for a set of request headers that Claude Code 2.1.273 (September 15, 2026) added for LLM gateways. Setting it to `1` enabled them:

```
CLAUDE_CODE_GATEWAY_HINT_HEADERS=1
```

Five headers came with that release:

```
x-claude-code-request-class
x-claude-code-agent-type
x-claude-code-prev-tool-durations
x-claude-code-compaction
x-claude-code-context-compacted
```

Because the feature was opt-in, upgrading to 2.1.273 was not enough to turn the headers on.